QuickDesign's backend, called the BFF, does several jobs in one call when `quickdesign spy add` registers a brand in the Spy Brands competitor ad library. It resolves the input to a numeric Facebook page ID, checks for duplicates by `facebook_page_id`, and fetches the canonical page name from a 1-ad probe. It then picks a category, generates a kebab-case slug, inserts the brand row with `idx=9999` (newest-first sort), and scrapes the initial ads. The response carries an initial `ad_count` along with:

```
{ success, data: brandRow, suggestedCategory }
```